A single setting on the SDK client can be enough to have refused Claude API requests tried on a different model, with no custom retry code. The price is an additional request for each retry, and the capability is still in beta. Among the three ways to retry after a refusal, this one is named client-side fallback.